**When exact-match tests reject good answers**

Tomás tests a question-answering tool for a legal team by comparing strings, and sound answers keep failing because they are phrased differently from his references. An LLM judge, a model that compares a Generated Answer with a reference Correct Answer, fits this problem. The July 2024 Claude Cookbook guide "Retrieval augmented generation" recorded such an evaluation with Claude 3.5 Sonnet as judge.

In that run, Claude 3.5 Sonnet graded substance over wording. It passed an answer that kept the reference's core information with no critical omission and no contradiction. One verdict read, "While the wording is slightly different, the substance and meaning are identical." Longer answers also passed when their extra steps or examples merely expanded on the reference. Tomás can apply the same standard: core content present, nothing critical missing, nothing contradicted.